**Q: Claude Code says "1 comment not read (no write access, or a bot that you haven't named)". I thought it picked up every comment on my PR?**

It doesn't read all of them. During a watch, the ongoing work that Claude does on a pull request after `/ship`'s review or when you type `/steward`, a line like that one means Claude skipped a comment. The message contains a link, so open it and read the comment yourself. If you agree with the feedback, tell Claude what to change. When you want Claude to read comments from a bot, or from a reviewer in a private bitbucket.org or Azure DevOps repository, add that reviewer or review bot.